# Design note: preparing your authorization server for Claude Tag agents

With federated agent access, Claude in Slack channels obtains access tokens from an authorization server that your organization connects. Three design decisions fall on the server's owner.

## Who the server accepts

The subject check belongs to your server. The console offers no connection check for token endpoints, so don't count on it to catch a loose rule. Accept only the full subjects of your own agents. The minimum acceptable alternative is to confirm that every token's subject starts with your organization's **Subject prefix**.

## What lifetime it issues

Set `expires_in`, the access token's stated lifetime, to a value between 5 minutes and 1 day if you want tokens reused. In that window a token is kept until roughly five minutes remain before expiry. The exception is a token shorter than 10 minutes, which is reused until it is halfway through its lifetime.

Outside the window there is no reuse. A token with no `expires_in`, or with one under 5 minutes, serves one request. Issuing tokens that last longer than a day doesn't reduce load, because they aren't cached and each request reaches the token endpoint again. This caching is current behavior and may change.

## What resource and scope values it expects

The connection has two optional fields, so the names your server uses should fit them. **Resource** must be an absolute URI of 256 characters or fewer, with no fragment and no spaces. **Scope** holds scope words separated by spaces, with a total of 256 characters or fewer and no quotes or backslashes. Both sets of limits are current behavior that may change.